# Questions and answers: Claude Code on Fedora and RHEL with dnf

**Is there an official dnf package?**
Yes. Claude Code publishes a signed dnf repository for Fedora and RHEL, alongside an apt repository for Debian and Ubuntu and an apk repository for Alpine Linux. All three are signed with the Claude Code release signing key.

**How is it installed?**
Write a repository file and then install the `claude-code` package. This version uses the `stable` channel:

```bash
sudo tee /etc/yum.repos.d/claude-code.repo <<'EOF'
[claude-code]
name=Claude Code
baseurl=https://downloads.claude.ai/claude-code/rpm/stable
enabled=1
gpgcheck=1
gpgkey=https://downloads.claude.ai/keys/claude-code.asc
EOF
sudo dnf install claude-code
```

**Why does dnf ask about a fingerprint?**
During the first install, dnf fetches the signing key and asks you to confirm it. Accept only after checking that the fingerprint reads `31DD DE24 DDFA B679 F42D 7BD2 BAA9 29FF 1A7E CACE`.

**Which channel should I pick?**
Most users are well served by `stable`, whose version is typically about one week old and which passes over releases with major regressions. Choose `latest` to get each release as soon as it ships, by setting `baseurl=https://downloads.claude.ai/claude-code/rpm/latest` in the same file.

**Will the package keep itself current?**
No. Installations made with a Linux package manager do not auto-update through Claude Code, so updates follow your normal system upgrade routine. On Fedora or RHEL, run `sudo dnf upgrade claude-code`. The equivalents on other distributions are `sudo apt update && sudo apt upgrade claude-code` for apt and `apk update && apk upgrade claude-code` for apk.